Priya leads a small backend team, and she spends long stretches working through problems with Claude Code in her terminal. When a session produces something useful, her colleagues only hear about it secondhand, because the work lives in her scrollback. She wants a way to hand them the result in a form they can open and look at.

Anthropic announced on June 18, 2026, in beta, that Claude Code can turn its work into shareable artifacts. An artifact captures a session as a live web page, such as a PR walkthrough or a dashboard, that updates as the work moves on. For Priya, that means the session itself becomes the material for the page she shares. The beta was announced for Team and Enterprise organizations, so her company needs one of those account types to try it.